**Is the new `Type` handling on beta resources a pattern I've already seen?**

*Years of using plain Messages in C# and Go. I'd like a mental model before migrating our beta code.*

You know it from `TextBlockParam.Type`, which already worked this way. For Claude API version `2026-10-21`, required fields with a single possible value follow it: in C# SDK v13 the property is a `JsonElement` that the constructor fills in, and in Go SDK v2 the field uses a type from the `shared/constant` package. Nearly all of the removed enums were the `Type` of a beta resource: Agents, Deployments, Deployment Runs, Dreams, Environments, Memory Stores, Sessions, User Profiles, and Vaults. Look under `Anthropic.Models.Beta` in C# and under `client.Beta` in Go.